**Q: Issuer is plain `https://auth.example.com`, no path. Which metadata URLs does an MCP client try?**

Two of them. For an issuer URL (the identifier of an authorization server) that has no path component, the Model Context Protocol (MCP) specification, version 2026-07-28, says clients MUST try:

1. OAuth 2.0 Authorization Server Metadata: `https://auth.example.com/.well-known/oauth-authorization-server`
2. OpenID Connect Discovery 1.0: `https://auth.example.com/.well-known/openid-configuration`

This shorter list applies only to path-less issuers. An issuer such as `https://auth.example.com/tenant1` has three endpoints to try instead. Whichever URL returns a document, your client still has to validate it: the `issuer` value inside MUST be identical to the issuer identifier used to construct the URL, here `https://auth.example.com`.